# Decision guide: where to look up Claude Tag spend

Claude Tag is Claude's usage in Slack, and its spend can be viewed in claude.ai or pulled through the Usage and Cost Analytics API. The right choice depends on how you need the spend broken down.

| You need | Use |
|---|---|
| Spend by channel or by kind of work, viewed in claude.ai | The analytics page at `claude.ai/analytics/claude-tag` |
| Spend by the Slack user Claude worked for | The cost endpoint grouped by `claude_tag_user_id` |
| Other breakdowns through the API | The cost endpoint grouped by `slack_channel_id` or `claude_tag_category` |

**The analytics page has no per-user view.** An admin who must assign spend to people or departments, for showback (reporting costs to them) or chargeback (recovering costs from them), needs the API. Grouping by `claude_tag_user_id` returns one row per attributed Slack user.

**Pick `cost`, not `cost_report`, for per-user figures.** The endpoint to call is `/v1/organizations/analytics/cost`, which is in beta and requires the `anthropic-beta: analytics-usage-cost-2026-08-24` header. The similarly named `/v1/organizations/analytics/cost_report` cuts each time bucket to the top 100 combinations without any warning, so at a larger organization some people can silently vanish from the results.

**Confirm that the API route is open to you.** The Analytics API is for organizations on a Claude Enterprise plan, and it takes a key with the `read:analytics` scope. If you are not the primary owner, ask that person for the key, since no one else can create it. They create it at `claude.ai/admin-settings/api-access`.